# Side by side: Claude Sonnet 5.5 and Claude Sonnet 5.6 at runtime

Five properties differ between the two models in ways that affect a running agent on the Claude API.

| Property | Claude Sonnet 5.5 | Claude Sonnet 5.6 |
| --- | --- | --- |
| Default effort level | `high` | `medium` |
| Thinking summary with `display: "summarized"` | Streams during the reasoning | Arrives after the reasoning ends |
| Warning before context editing (beta) clears old tool results | Yes | No |
| Strict tools per request | 20 | 256 |
| Reads thinking blocks from Claude Opus 5.5 and Claude Opus 5 | No | Yes |

**Effort.** Effort influences how much thinking a model does. A request that never sets it drops to `medium` on the newer model without an API error, so set `high` explicitly to keep it. One level name doesn't mean equal thinking on both models, so try several levels on your own tasks.

**Summaries.** On Claude Sonnet 5.6 the rest of the response still streams, but a streaming client waits for each summary. It should show progress and avoid timeouts in that gap.

**Context editing.** This beta feature can remove old tool results from a conversation. Confirm that an agent on Claude Sonnet 5.6 saves what it needs before the results go.

**Strict tools.** The rise to 256 is part of Claude Sonnet 5.6's higher schema complexity limits.

**Incoming reasoning.** Thinking blocks hold a model's earlier reasoning. A conversation keeps that reasoning when it moves to Claude Sonnet 5.6 from Claude Opus 5.5, Claude Opus 5, or Claude Sonnet 5.5. It doesn't when the move is from Claude Opus 5.6.